Inside a loop that builds one request per survey response, a market-research developer tries to switch on an experimental capability next to the model name and token limit. It seems like the natural spot, because every other setting lives there.

In the Claude Java SDK, a Message Batch (a set of Messages API requests processed asynchronously) has two builder levels. The inner `BatchCreateParams.Request.Params` builder describes one request through methods such as `.model()`, `.maxTokens()`, `.addUserMessage()` and `.addTool()`. The outer `BatchCreateParams` builder describes the batch, and that is where `.addBeta(...)` belongs. It does not go on `Request.Params`. The developer moves the call out of the per-response code, and submits through the beta client path with `BatchCreateParams` imported from `com.anthropic.models.beta.messages.batches`. In this snippet `betaName` is the beta's name and `request` is a built `BatchCreateParams.Request`:

```java
client.beta().messages().batches().create(BatchCreateParams.builder()
    .addBeta(betaName)
    .addRequest(request)
    .build());
```